Six phrases serve as triggers for the Flutter video skill in the partner-built Zoom plugin for Claude: "video sdk flutter", "zoom flutter video sdk", "flutter video session", "flutter_zoom_videosdk", "zoom custom video flutter" and "flutter live transcription zoom". They appear under the `triggers` key in the metadata that opens the skill's SKILL.md file in anthropics/knowledge-work-plugins. That metadata also sets the `user-invocable` flag to false and gives the skill its name, zoom-video-sdk-flutter:

```yaml
name: zoom-video-sdk-flutter
user-invocable: false
```